An engineering manager sent a colleague who works mostly in Japanese to a developer event in Tokyo, and afterwards a teammate asked how much of the day that colleague could have followed. For Code w/ Claude 2026 Tokyo, the answer depends on the part of the program.

Sessions ran primarily in English. Some were presented in Japanese, and the agenda marked them, for example "How to integrate Claude into your daily life" by Yuta Hayashi of Determinant, Inc. Live simultaneous interpretation was available in both directions throughout the event, so a Japanese speaker could follow the English talks and an English speaker could follow the Japanese ones. Office hours were held in English.